**I'm new to Unity and to Zoom's Video SDK. My plan is to set up the SDK wrapper first, join the session, and fetch a token afterwards. Is that the right order?**

No, the token comes first. In the Unity Lifecycle Workflow document of the Zoom plugin (a partner-built Claude plugin in the anthropics/knowledge-work-plugins repository), step one of the operational sequence is "Request token from backend." Your Unity app asks your backend for the token before it does anything with the SDK. Only after that does it initialize the SDK wrapper and its event handlers, and joining the session comes third. Your plan needs the token request moved from the end to the very beginning.